Arjun, a college student in Kochi, is looking for a birthday present for his sister. She likes small Indian labels that sell straight to buyers, and he doesn't want to hunt through one brand website after another to see what is out there.

Shop by Razorpay, a listing on the Claude marketplace, is built around that breadth. According to Razorpay's listing, it lets people shop across thousands of Indian D2C brands in one integration. D2C stands for direct-to-consumer, the kind of label Arjun's sister prefers. Razorpay says the coverage extends to stores on Shopify, on Fynd and on other commerce platforms, so brands running on different platforms are reachable through the same single integration.

For Arjun, that means adding Shop by Razorpay once, using its "Add to Claude" link, rather than setting up something separate for each store.